**We set our channel to mention-only, yet Claude just answered in a thread where nobody tagged it. Bug?**

That is the expected behavior. In Claude Tag, when a Slack channel's **How Claude participates** setting is **Only when @-mentioned**, Claude waits for a person to @-mention it before replying to the channel's messages. The option has one exception: in a thread that Claude is already part of, it can also reply with no mention. So an untagged follow-up in a thread where Claude was already participating can still get an answer.

If that thread is the problem, quiet it by asking Claude inside the thread:

```text
@Claude only respond when I @-mention you
```